At a design review, Amara's colleague argues that their MCP inventory server should keep leaning on the connection to hold state, since it feels simpler than passing IDs around. Amara wants a concise counterargument.

SEP-2567, the Model Context Protocol proposal created on 2026-03-11, gives one. It holds that explicit identifiers can serve application state, and that the session abstraction adds constraints without a matching benefit. It names three: sessions have fixed cardinality, their lifetime is undefined, and list endpoints cannot be cached across session boundaries. Amara can propose that their tools return an identifier for each piece of state and accept it in later calls, which is the state-handle pattern the SEP describes. For binding protocol rules she should point to the current MCP specification, because the SEP is a historical record.